**`./scripts/test` in anthropic-sdk-python: the test matrix**

`./scripts/test` is the entry point for running the tests of the Anthropic Python SDK, and one invocation covers several combinations. It runs the suite under Pydantic v2 on both the oldest and the newest supported Python. It then runs the suite again under Pydantic v1, on the oldest Python only, because Pydantic v1 doesn't support the newest. On the newest Python it also runs the MCP tests against `mcp>=2`. Setting the `UV_PYTHON` environment variable narrows the run to one version.

```sh
./scripts/test
```